Blocking Claude Code from launching against a cloud provider or a gateway, as an organization preparing for the Claude Enterprise HIPAA configuration may want, takes one key in the right place. The place is endpoint-managed settings, meaning the managed settings deployed to developers' computers. Server-managed settings alone leave a gap, since a developer could still start a session on a provider or gateway. The key is `allowedProviders` with the value `["anthropic"]`. Claude Code honors it from v2.1.285 onward, and earlier versions can still start on those connections.